A two-turn chat about a long report is enough to have the Claude API compare requests for prompt cache problems. With the Python SDK, keep the model, `cache_control` and system prompt the same, append the first reply to the history, and link the second call to the first by response `id`. The feature doing the comparison is cache diagnostics, enabled by passing `diagnostics` to `client.beta.messages.create`.

```python
import anthropic

client = anthropic.Anthropic()
SYSTEM = "You answer questions about this report. <document>...</document>"
question = {"role": "user", "content": "List the main findings."}

r1 = client.beta.messages.create(
    model="claude-opus-5-6",
    max_tokens=1024,
    cache_control={"type": "ephemeral"},
    system=SYSTEM,
    messages=[question],
    diagnostics={"previous_message_id": None},
)

r2 = client.beta.messages.create(
    model="claude-opus-5-6",
    max_tokens=1024,
    cache_control={"type": "ephemeral"},
    system=SYSTEM,
    messages=[
        question,
        {"role": "assistant", "content": r1.content},
        {"role": "user", "content": "Expand on the second finding."},
    ],
    diagnostics={"previous_message_id": r1.id},
)
```